# Code review: upgrading a PHP service to Anthropic SDK 0.5.0

**Pull request:** move a service from version 0.3.0 of the Anthropic PHP SDK (anthropic-sdk-php) to 0.5.0 and adopt Structured Outputs.

**Comment 1, blocking.** This line survived the upgrade:

```php
$row = $message->toArray();
```

`toArray()` was an alias to `__serialize()`, and 0.4.0 (2025-11-24) removed it in favour of `toProperties()`. Please change it:

```php
$row = $message->toProperties();
```

That release had two other breaking changes: client methods were redesigned, and services and service contracts were exposed. Each client call should be rechecked. Real enums also arrived in 0.4.0.

**Comment 2, blocking.** The branch still mentions the `omittable` flag type. One of the two breaking changes in 0.5.0 (2026-01-30) replaced it with plain `null`. The other switched all class properties to camel casing, so the property accesses need a pass as well.

**Comment 3, blocking.** The new request places the message format in `output_format`. Version 0.5.0, which added Structured Outputs support in the Messages API, moved the format into `output_config`. The structured outputs beta had first been supported in 0.4.0, before that migration.

**Comment 4, suggestion.** The description says the service wants access to raw responses. Raw methods and raw response support came in 0.4.0. Then 0.5.0 added a `BaseResponse` class for accessing raw responses and split services into normal and raw types, so the SDK covers this already.

**Comment 5, optional.** Setters in 0.5.0 were allowed to take either model class instances or arrays, so converting everything to one form first is unnecessary. Idempotency header support was added in the same release.